**`response.usage` cache fields (Claude API, TypeScript SDK)**

Three fields on `response.usage` show how prompt caching handled a request. `cache_creation_input_tokens` counts the tokens written to the cache, `cache_read_input_tokens` counts the tokens served from it, and `input_tokens` counts the uncached tokens. Here `response` is the value returned by `client.messages.create`, and logging all three verifies whether a cache hit occurred.

```typescript
console.log(response.usage.cache_creation_input_tokens); // written to cache
console.log(response.usage.cache_read_input_tokens);     // served from cache
console.log(response.usage.input_tokens);                // uncached
```